**Sandbox image and environment key: operator responsibilities**

The sandbox image and the environment key are two things you look after in a Claude Managed Agents (beta) self-hosted sandbox. The image needs hardening. The key, which your worker program authenticates with, needs storing and rotating. Both jobs are yours because self-hosting makes you the operator of the worker hosts. On Claude Platform on AWS and Claude Models on Google Cloud (Anthropic managed), the worker uses the platform's credentials instead of an environment key.